# Pull Request: Split the PDF Skill Into Three Files

**Summary.** Our PDF Agent Skill for Claude Platform keeps everything in `pdf/SKILL.md`, its main instruction file, and the body is nearing 500 lines. For optimal performance the body should stay under 500 lines, and approaching that limit is the cue to move content into separate files. This change follows the layout of Anthropic's PDF Skill example.

**What stays in `pdf/SKILL.md`.** The overview remains, along with a Python quick start that uses `pypdf`:

```python
from pypdf import PdfReader, PdfWriter

# Read a PDF
reader = PdfReader("document.pdf")
print(f"Pages: {len(reader.pages)}")

# Extract text
text = ""
for page in reader.pages:
    text += page.extract_text()
```

The overview now has two pointers: `./reference.md` for advanced features, JavaScript libraries and detailed examples, and `./forms.md` for filling out a PDF form.

**New file `pdf/reference.md`.** It collects what the main instructions don't cover: advanced PDF processing features, detailed examples and additional libraries. One of them is `pypdfium2`, a Python binding for PDFium, Chromium's PDF library.

**New file `pdf/forms.md`.** The form-filling workflow moves here. Its first step determines whether the PDF has fillable form fields:

```bash
python scripts/check_fillable_fields <file.pdf>
```

The result leads to either the "Fillable fields" or the "Non-fillable fields" instructions. The fillable branch begins with:

```bash
python scripts/extract_form_field_info.py <input.pdf> <fields.json>
```

**For reviewers.** Both commands are run from the directory that contains `forms.md`. Please confirm that the file says so, and that both pointers in the overview resolve.